"Why does Claude know this file exists?" a product marketer asks. He had Claude list a OneDrive folder through the Microsoft 365 connector, and the answer included a launch plan that Claude refuses to open.

This is expected with sensitivity label blocking, a beta for Claude Enterprise plans that keeps Claude from content with chosen Microsoft Purview sensitivity labels. It withholds the content, but some details stay visible. SharePoint and OneDrive folder listings show a blocked file's name, size, modified time, and link. Email has a similar gap: a message that isn't blocked lists its attachments by name, type, and size, including a blocked attachment.

If the marketer asks Claude to open the launch plan, Claude gets a notice instead of the content. A file name such as "Spring launch pricing" remains readable in the listing.